**Getting log messages from an MCP server**

Three items left the Model Context Protocol (MCP) when specification revision 2026-07-28 adopted SEP-2575: `ping`, `logging/setLevel` and `notifications/roots/list_changed`. A client that wants `notifications/message` output under that revision therefore states a log level on each request where it wants that output. Servers are forbidden (MUST NOT) from emitting those notifications for any request that left the level out. The level goes in the request's `_meta`, under the key `io.modelcontextprotocol/logLevel`.